**Must I call Claude again to get positions on the archival scan?**

*We send a working copy to the Claude API but crop from a full-resolution scan of the same page.*

A second call isn't needed. Convert Claude's pixel output to relative coordinates by dividing x and y by the resized width and height of the image it processed. Those [0, 1] values can then be multiplied by the dimensions of wherever you act: the original image, a full-resolution scan, or a screen.

```python
rel_x, rel_y = 0.5, 0.25
on_upload = (rel_x * 1075, rel_y * 1520)  # (537.5, 380.0)
on_scan = (rel_x * 2150, rel_y * 3040)    # (1075.0, 760.0)
```

This Python reuses one detection twice. When the surface is a HiDPI screen whose screenshot pixels differ from logical coordinates, also divide by the display scale factor.